A customer-support widget for a kitchen-appliance brand joins each chat's messages into one Ruby string. To get that text uploaded for Claude, its developer writes it to a temporary file, uploads the file and then removes it.

The detour through disk is unnecessary. The Claude Files API in the Anthropic Ruby SDK accepts data that is already in memory. The content goes into `Anthropic::FilePart`, the SDK's upload wrapper, together with a `filename:` and a `content_type:`.

```ruby
file = client.files.upload(
  file: Anthropic::FilePart.new(content, filename: "notes.txt", content_type: "text/plain")
)
```

In this call `content` is the joined chat text, `filename:` names the upload, and `content_type:` marks it as plain text. A Messages API request can then refer to the upload by passing `file.id` as `file_id`. `client.files` works without a beta header on SDK 1.64.0 or later.